**Does the Claude Ruby SDK need special classes to let Claude carry on while my slow job finishes?**

No, a plain hash and a string do it. The feature is async tools on the Messages API: you reply to the slow tool call immediately with a running result and send the final one when the job ends. Here are a client with 10 retries and the wait tool:

```ruby
client = Anthropic::Client.new(max_retries: 10)
wait_tool = {type: "wait_20261101", name: "wait", max_wait_seconds: 600}
```

Put that hash in `tools` beside your own tools. Claude calls `wait` when it has nothing more to do or say until a result arrives, and your application holds that call. On the first `tool_result` for the slow job, set `status: "running"`.